How much would the team have to relearn? A podcast network's engineering lead asked this before approving a plan to stop operating the worker process behind its show-notes assistant, which was written with the Claude Agent SDK.

The vocabulary survives the move to Claude Managed Agents (beta, header `managed-agents-2026-04-01`). Her developers already think in agents, tools and sessions, so most of the effort is matching each SDK configuration object to its API counterpart. `ClaudeAgentOptions(...)` becomes `client.beta.agents.create(...)`, and `ClaudeSDKClient(...)` or `query(...)` becomes `client.beta.sessions.create(...)` followed by events. The substantive change is where the agent executes: the SDK runs in a process the network operates, and Managed Agents runs in Anthropic's infrastructure. Custom tool functions stay in the team's process, and a few SDK conveniences, such as counting turns with `max_turns`, become client work. On Amazon Bedrock, parts of the migration differ.